**Q: My understanding is that "just-in-time" access means the agent holds nothing standing and gets tokens lasting minutes. Have I got that right?**

Yes, that is how Anthropic's "Zero Trust for AI Agents" guide describes it. Just-in-time (JIT) access grants permissions only when they are needed and revokes them immediately after use. Instead of keeping standing access, an agent requests credentials for a specific operation, scoped to specific resources for a defined duration. The guide says token lifetimes should be measured in minutes rather than hours or days.

The benefit shows up if agent infrastructure is compromised: exposure stays limited because the attacker finds no cached credentials to steal.